**Returning search matches to Claude after a `tool_search` call**

Once a client-side semantic search has picked the matching tools, the application has to tell Claude which ones it found. It does so with references by name rather than full definitions, wrapped in a reply tied to the ID of Claude's call. In Python, the Claude Cookbook recipe "Tool search with embeddings," published November 24, 2025, builds that reply while using the `advanced-tool-use-2025-11-20` beta header:

```python
tool_references = [
    {"type": "tool_reference", "tool_name": result["tool"]["name"]} for result in results
]
reply = {"type": "tool_result", "tool_use_id": block.id, "content": tool_references}
```

The outer block is a `tool_result`, and each item inside is a `tool_reference` content block.